**Long meeting block this afternoon. What do I tell `/claude-api latency-optimize` so it works on our Claude API code alone, and what will I come back to?**

Give it a time and an amount:

```
/claude-api latency-optimize find what you can, I'm out for two hours, keep it under fifty dollars
```

It asks nothing. The fifty dollars is consent to spend up to that figure, and the two hours is a limit as well. It states briefly what it will do and which credential variable and base URL the runs use, and its assumptions go in the report. Your application's files stay as they were: each change is made and timed in a temporary copy of the project and comes back as a patch file, timing code included.